# Why an Eval Outlives the Hill-Climb That Used It

A `/claude-api hillclimb` run leaves two things behind: changes to a Claude-powered app, and the eval that measured them. The changes in the pull request are only half the value. The eval has at least three more jobs.

**Checking other models now.** A prompt or other artifact tuned on one model may be meant for several. Since failures depend on the model, the measured gain can't be assumed elsewhere. One re-run of the winner on each additional model, reported with per-model numbers, comes before any recommendation.

**Guarding quality during cost or speed work.** If the hill-climb's goal was neither cost nor latency and one of them still matters, `/claude-api cost-optimize` addresses spend and `/claude-api latency-optimize` addresses speed. Neither takes the eval's failures as its starting point the way a hill-climb does. They begin with where the money or the time goes, and the eval serves as the check that quality holds.

**Re-baselining later.** When the next model arrives, a committed eval can produce a fresh baseline without being rebuilt.

That last job explains the recommendation at hand-back. If the eval and flow directory aren't in the repository yet, the app's owner gets the same three options offered after the eval was first built:

1. Commit the eval.
2. Commit the eval and its transcripts.
3. Don't commit.

Multiple rounds have added files by this point, so the file and size counts shown with these options need to be fresh ones. Committing the eval is the recommended choice.